An invoice-processing service has grown a class called `ReplyBuilder`. It appends text fragments to a `StringBuilder`, tries to piece tool calls back together, and has separate fields for why Claude stopped and how many tokens were used. Each new requirement adds another branch to it.

The Anthropic Java SDK already ships this logic as `MessageAccumulator`. A streamed response arrives as events, many of which carry deltas, the small incremental pieces of content. The accumulator takes those events and builds the final message, including its content, tool calls, stop reason and usage. Joining deltas by hand is the thing to avoid, so `ReplyBuilder` can be deleted.

```java
MessageAccumulator accumulator = MessageAccumulator.create();
try (StreamResponse<RawMessageStreamEvent> streamResponse = client.messages().createStreaming(params)) {
    streamResponse.stream().forEach(accumulator::accumulate);
}
Message message = accumulator.message();
```

The last line throws unless the stream was read to its end. Code that streams through `client.beta().messages()` uses `BetaMessageAccumulator`.